`body_ref` is an attribute of Claude Code's `claude_code.api_request_body` OpenTelemetry event, emitted only in file mode. It gives the absolute path to a `<dir>/<uuid>.request.json` file that contains the untruncated request body. In this mode the event has no inline `body` attribute, which belongs to inline mode (`OTEL_LOG_RAW_API_BODIES=1`). File mode is selected with `OTEL_LOG_RAW_API_BODIES=file:<dir>`:

```bash
export OTEL_LOG_RAW_API_BODIES=file:/tmp/claude-bodies
```